**Q: Apart from authorization, are there headers I have to send when I ask the Claude API for a federation rule's workspaces?**

The List Federation Rule Workspaces endpoint (`GET /v1/organizations/federation_rules/{federation_rule_id}/workspaces`) accepts two further headers, and both are optional. `anthropic-version` is a string, sent for example as:

```
anthropic-version: 2026-10-21
```

`anthropic-beta` takes an array of `AnthropicBeta` values. The credential is the part that isn't optional: the request needs an OAuth access token with the `org:admin` scope, passed in the `Authorization: Bearer` header. Admin API keys are not accepted on this endpoint.